# Finding the scope for a Zoom webinar report

Five kinds of webinar report appear in the Reports table of `granular-scopes.md`, the OAuth scope reference in the partner-built Zoom plugin for Claude (anthropics/knowledge-work-plugins repository). Participant data is paired with `report:read:list_webinar_participants` and poll data with `report:read:list_webinar_polls`. The Q&A report goes with `report:read:webinar_qna` and the survey report with `report:read:webinar_survey`. Webinar detail reports use the shortest name, `report:read:webinar`. Each granular scope ends in `:admin` or `:master`, as the survey pair shows:

```
report:read:webinar_survey:admin
report:read:webinar_survey:master
```